Claude Tag, which Carvana runs in its Slack channels to investigate alerts, is credited with two headline results in Anthropic's case study of the online car retailer. Alerts in Carvana's retail science channel fell by 56% after Claude Tag began resolving the root causes behind them. Carvana's wholesale platform team got answers 65% faster in issue and alert triage, because Claude Tag checked tickets and code itself.